**Dictation on the Claude mobile apps**

Dictation is a feature of the Claude mobile apps that lets a user speak a prompt to Claude instead of typing it. A prompt is the message a user sends for Claude to answer. When dictation is used, the user says that message aloud, and the speech is turned into text before it prompts Claude.